Asking Claude to "Create a PowerPoint presentation about Q3 results" makes it apply the PowerPoint skill by itself, as long as Code execution and file creation is enabled. No explicit command is needed, because Claude determines from the request when a skill applies. The same holds for building or manipulating Excel spreadsheets, writing professional Word documents, and creating or processing PDFs. These capabilities come from Anthropic's built-in skills, which all Claude users can access.